A history department head worries that struggling readers will be handed different document questions than their classmates, and that teachers won't know where each question gets hard. He asks how the tasks are stored.

The `k12-lesson-differentiation` skill for Claude for Teachers keeps social studies source analysis tasks in `differentiation.json` under `shared.t1` through `shared.tN`, one task per key, shared by all tiers. Each key has two facets:

```
{teacher: "the difficulty and what to watch for, as a plain sentence", student: <the task>}
```

The `teacher` value is a plain sentence about the difficulty and what to watch for; the `student` value is the task itself. Worksheets pull each task with a block like this, followed by a workspace block:

```json
{"type": "from_shared", "key": "tN", "label": "N"}
```

The task text is therefore identical on all three tiers and never re-typed.